Before executing an analysis, Claude is told by Anthropic to screen the request for red flags such as restricted or PII data, gated domains and high-stakes asks, and to escalate anything out of scope. It then clarifies the period, the segment and the business decision involved, looks for existing dashboards, and picks a source, favoring governed or aggregated tables. Execution follows, with required filters and adversarial review, and the insights are delivered with their methodology. Together these seven steps are the Quick Start Workflow in Part 1 of Anthropic's warehouse skill skeleton, published June 3, 2026.